**Q: Charts from an MCP tool, Claude on Microsoft Foundry, hosted on Azure. Do the images get through?**

No. When an MCP tool returns an image to a Foundry deployment hosted on Azure (the option that runs inference on Azure infrastructure), the image is replaced with text. The request raises no error, so error handling will not catch the substitution. Other features that Azure hosting lacks, such as code execution and the Files API, behave differently and fail visibly with `400 Bad Request`. The image replacement is a limitation of Azure-hosted deployments, so a workflow that depends on chart images from MCP tools belongs on Foundry's other option, Hosted on Anthropic.